Commuters use a news-briefing assistant on trains, and tunnels cut off streamed answers halfway. The developer needs a rule for what to send next.

For message threads (a Messages API beta, header `message-threads-2026-08-12`), when a continue request's stream drops before `message_stop`, the first step is to send that same continue request again. The API may reject the retry with `thread_already_continued` or `thread_continue_in_flight`, because the connection could have failed while the server was still generating or after it saved the response. In that case the app replays its exact copy of the full conversation in a new create request, which is safe.

The SDK thread helper doesn't retry the continue request after a dropped stream. One exception also applies: if the dropped stream involved a strict tool or a JSON output format, the app shouldn't continue the thread and should start a new one ending with its last message.